An HR business partner at a small furniture maker keeps leave records in a spreadsheet and policies in a folder on her laptop. She wonders whether an employment law assistant is usable without her company buying new systems.

The employment-legal plugin in Anthropic's claude-for-legal GitHub repository can work with three kinds of outside systems. One is an HRIS, meaning the HR system of record: Workday, BambooHR, Rippling or ADP. Another is document storage: Google Drive, SharePoint or Box. The third is Slack. None of them is required. As the plugin's setup script puts it, "Core features work with file access alone."

A feature that needs a missing connector falls back to a manual method instead of failing silently. In her case, with no HRIS, leave tracking falls back to a local register.